**Must I dig through content blocks and raw JSON to get tool arguments?**

*Coming from hand-rolled HTTP code, I expected to filter blocks and poke at JSON values. What does the Anthropic Rust SDK give me?*

Three helpers cover it. `reply.tool_uses()` iterates the tool calls in Claude's reply. On each call, `parse_input()` returns the input as the tool's Rust type, and `result()` builds the answer for that call. Because parsing can fail, collect into `anthropic::Result<Vec<_>>`:

```rust
#[derive(serde::Deserialize, schemars::JsonSchema)]
struct GetWeather {
    /// The city to look up
    city: String,
}

let results = reply
    .tool_uses()
    .map(|call| {
        let GetWeather { city } = call.parse_input()?;
        Ok(call.result(format!("It's sunny in {city}")))
    })
    .collect::<anthropic::Result<Vec<_>>>()?;
```

Send `results` back as a user message with `MessageParam::user(results)`. The SDK is in beta.